**A copy into a Cowork folder is missing file names**

An error during a copy, followed by a result in which each hard-linked file kept just one of its names, points to a limit of folders connected to a Cowork session: hard links can't be made there. It shows up when you unpack an archive containing hard links, and when a folder with hard-linked files is handled by `cp -a`, `rsync -H`, or `mv` from outside the connected folder. The commands to use are `cp -r`, or `rsync` with `-H` left off.